Pennylane is an accounting and financial management platform whose users are SMEs (small and medium-sized enterprises) and the accounting firms that work with them. It has a connector for Claude, listed in the claude.com marketplace under the name Pennylane. Through that connector, a Pennylane user can put questions to Claude about the data held in the platform, and the access Claude receives is read-only.